Automatic activation happens one workspace at a time, so an organization can end up with Access Transparency records of Anthropic staff views for some workspaces and none for the rest. The trigger is taking certain steps in a workspace on Claude Platform, Claude Platform on AWS or Claude Models on Google Cloud (Anthropic managed). No request to Anthropic is involved. This route is open to organizations that have Enterprise Data Controls or Enterprise Frontier Safeguards.